Hoping to trim costs, a developer at a real-estate site rewrites his research agent so that it hands out many tiny assignments, one per figure, instead of a few broader ones. The bill goes up. This is the floor cost of delegation in a Claude Managed Agents (beta API) multiagent team, where an orchestrator sends briefs (task descriptions) to workers running in their own threads. Each worker thread pays a fixed setup overhead. The Claude Cookbook authors found that splitting the same work into more, narrower briefs raised their bill instead of lowering it, so brief granularity has an optimum. Their own design sent one brief per national park. The developer can group related lookups into fewer briefs and compare each variant's `usage.list_cost`, the server-computed token cost at public list rates.